`for await (const event of messageStream)` is the inner loop of a streaming beta tool runner in the Claude TypeScript SDK, and it spans the events of one runner iteration. Within `content_block_delta` events, `text_delta` holds answer text in `event.delta.text`, and `input_json_delta` holds tool input fragments in `event.delta.partial_json`.

```typescript
for await (const event of messageStream) {
  switch (event.type) {
    case "content_block_delta":
      switch (event.delta.type) {
        case "text_delta":
          process.stdout.write(event.delta.text);
          break;
        case "input_json_delta":
          process.stdout.write(event.delta.partial_json);
          break;
      }
      break;
  }
}
```